Finishing gracefully as tokens ran down was the behavior that one April 16, 2026 beta aimed at on Claude Opus 4.7. The developer supplied an advisory token figure spanning the loop's thinking, tool calls, tool results, and output. The model watched that figure count down and set priorities for its work accordingly. Enabled by including the `task-budgets-2026-03-13` beta header in requests, this figure is called a task budget.